A support-bot developer has a saved conversation in one window and a slow trace in another. He matches Claude's tool requests to timing data by comparing timestamps, and he often guesses wrong.

OpenTelemetry tool spans from the Claude API and the Anthropic SDK carry an exact join key, `gen_ai.tool.call.id`. What it refers to depends on the product:

- **Messages API:** the `id` of the block in which the model asked to use the tool, which is a `tool_use`, `server_tool_use` or `mcp_tool_use` block.
- **Managed Agents:** the ID of the event in which the agent asked to use the tool, which is an `agent.tool_use`, `agent.mcp_tool_use` or `agent.custom_tool_use` event.

His bot uses the Messages API, so he copies the block's `id` from the saved response and searches his traces for a span with that value in `gen_ai.tool.call.id`.